**Q: We keep an audit view that pairs each web search Claude makes with what came back. When I'm streaming from the Messages API, how do I know which results belong to which search?**

Match on the ID. The search call streams as a `server_tool_use` content block with an `id`. The results come afterward in a separate content block of type `web_search_tool_result`, and its `tool_use_id` field holds that same value.

In one streamed response from `claude-opus-5-6` using the `web_search_20250305` tool, the block at index 1 is the `server_tool_use` call with `"id":"srvtoolu_014hJH82Qum7Td6UV8gDXThB"`. The block at index 2 is the `web_search_tool_result` with `"tool_use_id":"srvtoolu_014hJH82Qum7Td6UV8gDXThB"`. Store each call under its `id` when its block opens, then look it up by `tool_use_id` when a results block appears.